**Porting a Managed Agents tool handler from Java to PHP, and maybe Go later. Can I reuse `toolUseId` as is?**

No, the capitalization changes between SDKs. Claude Managed Agents (beta) has two ID fields for tool responses: `tool_use_id` on `user.tool_confirmation`, which answers a permission request, and `custom_tool_use_id` on `user.custom_tool_result`, which returns a custom tool's output. Each SDK spells them like this:

| Field | Java | PHP | C# and Go |
| --- | --- | --- | --- |
| `tool_use_id` | `toolUseId` | `toolUseID` | `ToolUseID` |
| `custom_tool_use_id` | `customToolUseId` | `customToolUseID` | `CustomToolUseID` |

So your Java `toolUseId` becomes `toolUseID` in PHP, ending in a capital `ID`, and `ToolUseID` in Go or C#, which also capitalize the first letter.